Where your code runs determines how it can check a Claude Code session token. A wrapper script executing inside the session may rely on the runner binary's built-in decoder. A service elsewhere on your network performs cryptographic verification using Anthropic's published keys. Both routes apply to the same credential, the signed JWT in `CLAUDE_CODE_SESSION_ACCESS_TOKEN`, which sessions receive in self-hosted environments, a public beta feature of the Team and Enterprise plans.